A fan-out pattern sends N Claude API requests that share a prompt prefix. To make it benefit from prompt caching, stagger the launch: send one request, wait for its first streamed token, and then fire the remaining N-1. Waiting for the full response is unnecessary, since a cache entry is readable as soon as streaming begins. The later requests read the entry that the first request just wrote.